The enumeration phase of asset-comps, a skill in Anthropic's anthropics/life-sciences repository, finishes in four steps. Claude is told to create the `<workdir>/waypoints` directory, write `waypoints/enumeration.json` with all competitors (its schema is in `waypoint-schemas.md`), and checkpoint with the user before proceeding to Phase 2. Only once the user continues does it update `waypoints/progress.json` with the following value.

```
current_phase="research"
```